**Q: Beyond confidence scores, what physical properties of the interface does BindCraft check by default?**

As reported in the methods of Pacesa et al. 2025, BindCraft's default interface-physics filters are shape complementarity > 0.60, more than 3 interface hydrogen bonds, fewer than 4 unsatisfied buried polar atoms at the interface, and binder surface hydrophobicity < 35 %. The thresholds reference of Anthropic's binder-gauntlet skill (anthropics/life-sciences) gives these four values for orientation. It also warns that inequality inclusivity, meaning whether a value exactly at the boundary passes, should be checked against BindCraft's `default_filters.json` before the numbers are quoted as exact.